**Claude Opus 5: complete tasks from a complete specification**

Claude Opus 5 finishes full coding tasks rather than leaving stubs or placeholders in the code. It performs best under two conditions: it receives the complete task specification up front, and it is then left to run. For a multifile feature, a developer puts all of the requirements in the opening prompt and lets Claude Opus 5 carry the work through to the end.